**Question:** Diabetic retinopathy codes. Can Claude tell me which ones split by severity?

**Answer:** It can, with the ICD-10 connector, which gives Claude access to the 2026 ICD-10-CM diagnosis codes. Ask: "Search for diabetes codes with retinopathy complications - which codes distinguish between severity levels?" Auditors and Clinical Documentation Improvement (CDI) specialists use this kind of request to see which diagnosis codes separate one level of a complication from another when they review documentation specificity. The connector's `search_codes` tool finds diagnoses by disease name or medical terminology. By default, its description searches return only HIPAA-valid codes and leave out category headers, the shorter grouping codes that can't be billed.